December 21, 2026 is the earliest date on which the GitHub repository anthropics/prompt-eng-interactive-tutorial will be archived, according to a README warning that sets the archiving for that day or later. The warning is headed "No longer maintained." and explains that the course targeted models which have since been retired. The course in question is Anthropic's Prompt Engineering Interactive Tutorial.